Grace, an operations developer at a furniture retailer, packaged a billing credential and a status-page rule for the returns team, yet nothing changed in their Slack channel. A new Claude Tag bundle applies nowhere until it is attached.

She attaches it with the Claude Tag API (beta, Claude Enterprise plans). First she calls `GET /v1/organizations/claude_tag/slack_channels` with Slack's `slack_workspace_id` and `slack_channel_id`, and takes the `id` from `data`. If `data` is empty, the channel needs setting up first. Then, with a `write:claude_tag` key, she sends:

```bash
curl -X POST \
  "https://api.anthropic.com/v1/organizations/claude_tag/bundles/$BUNDLE_ID/targets" \
  -H "content-type: application/json" \
  -H "x-api-key: $ANTHROPIC_API_KEY" \
  -H "anthropic-version: 2026-10-21" \
  -H "anthropic-beta: experimental-claude-tag-2026-10-21" \
  -d '{
    "type": "slack_channel",
    "slack_channel_id": "slch_011CZkZmRt4vNq8sHbYw2KdX"
  }'
```

In this body, `slack_channel_id` holds the looked-up `slch_...` value, not the ID that Slack shows, such as `C05HJKL6MNP`. Anyone who can work with Claude in the channel can have it use the credential.